Priya, a backend developer, has Claude Code run a slow integration suite in the background after edits. Claude finishes its reply, she waits at her desk, and the test results don't reach Claude until she types another message.

This is how async hooks behave in Claude Code. A hook is a command that runs automatically at a point in the session, and setting `"async": true` on a `type: "command"` hook runs it in the background. When the session is idle, the hook's JSON response waits until the next user interaction.

If Priya wants a failing suite to rouse Claude without her typing, she can run the hook with `asyncRewake` and have the script exit with code 2 on failure. That exit wakes an idle session immediately. One difference matters for slow suites: Claude Code still enforces `timeout` on an `asyncRewake` hook, but not on an async hook running in the background.